**Q: My Claude Code conversation is getting long. Can I shrink only part of it instead of the whole thing?**

The rewind menu (`/rewind`) offers two summarize actions that work relative to the prompt you select:

- **Summarize from here** condenses everything from that point onward into a summary, which frees space in the context window.
- **Summarize up to here** condenses what came before that point and leaves the later messages as they are.

Choose the first when the recent stretch is the verbose part, and the second when the early history is what you can compress. Either way, Claude Code puts a **Summarized conversation** marker in the spot where the compressed messages used to be.